**One of our Claude organizations never had zero data retention. Will the exemption in the Enterprise Frontier Safeguards application give it that?**

No. The data retention exemption doesn't turn Legacy zero data retention (Legacy ZDR) on. It builds on Legacy ZDR where an organization already has it, and lets that organization use supported Covered Models, the models that require data retention, under Legacy ZDR. An organization without Legacy ZDR remains without it.

Having Legacy ZDR isn't sufficient by itself, either. The exemption reaches only organizations that are for internal use and don't have HIPAA readiness turned on. You request it through the application for Enterprise Frontier Safeguards (EFS, in beta) in Anthropic's Verification Portal.